A plant manager receives a request for a part far larger than anything his floor can handle. He wants no effort wasted on it, but he also wants his estimator free to pursue it.

The `customer-inquiry-intake` skill in Anthropic's Claude for Manufacturing plugin treats this as a hard disqualifier, a violation that ends the automated sequence at the constraint check and does not merely feed the score. There are three: the wrong process entirely, a part outside the size envelope, and a certification the plant does not hold. When one is determinable from stated facts, the skill has Claude return a no-bid recommendation with its specific reason, before any customer questions are drafted.

The stop applies to the sequence, not the inquiry. His estimator can override it and proceed. The inquiry stays open, and nothing about it is cancelled or closed.